# Questions and answers: finding information across matters in the corporate-legal plugin

These answers cover the `matter-workspace` skill in the corporate-legal plugin of Anthropic's claude-for-legal repository, which gives each client matter its own folder and `matter.md` file.

**How do I get an overview of my matters?**
`/corporate-legal:matter-workspace list` goes through `matters/*/matter.md` and extracts status from each file's front-matter or first few lines. It prints a six-column table: Slug, Client, Matter type, Status, Opened and Active. The active matter carries a `*`, and any matters in `_archived/*` sit under their own "Archived" heading.

**What does a `matter.md` file contain?**
At the top is a work-product header that varies with the user's role, per the plugin config's `## Outputs` and `## Who's using this` in the practice-level CLAUDE.md. Next come the slug, the opened date as YYYY-MM-DD, the status and a confidentiality level of standard, heightened or clean-team. The remaining sections are Parties, Matter type, Key facts in 2–5 sentences, Matter-specific overrides, Related matters and Notes on confidentiality.

**Where does a one-off departure from the playbook go?**
It goes under "Matter-specific overrides", which is reserved for deviations from the practice-level playbook that apply to that matter alone. The template's illustrations cover a limitation-of-liability (LoL) cap, tone and governing law:

```markdown
- [e.g., "LoL cap: client requires 24 months, not house standard 12."]
- [e.g., "Tone: relationship-preserving — counterparty is a strategic partner."]
- [e.g., "Governing law: must be English law, not Delaware."]
```

**Can a skill compare positions across several matters?**
Two conditions apply. The `Cross-matter context:` flag in the practice-level CLAUDE.md must be `on`, and the user must ask explicitly, for instance for a comparison of liability-cap positions across the last five vendor matters. Even with the flag `on`, only the active matter is loaded by default.